**Where should the refusal branch go: inside the `with` block or after it?**

I'm streaming `claude-opus-5-6` with the Anthropic Python SDK and keeping a `messages` list.

**Answer:** Fetch the final message inside the block, then branch after it:

```python
client = anthropic.Anthropic()
messages: list[anthropic.types.MessageParam] = [
    {"role": "user", "content": "How do I prevent buffer overflows in C?"}
]

with client.messages.stream(
    model="claude-opus-5-6",
    max_tokens=1024,
    messages=messages,
) as stream:
    for text in stream.text_stream:
        print(text, end="", flush=True)
    response = stream.get_final_message()

if response.stop_reason == "refusal":
    messages.pop()
    print("\n[This response was stopped. Try rephrasing your message.]")
else:
    messages.append({"role": "assistant", "content": response.content})
```

`stream.get_final_message()` gives you the response with its stop reason. When a safety classifier has refused the stream, `messages.pop()` drops the declined user turn and the notice tells the user what happened. Any other stop reason takes the `else` path, which saves `response.content` as the assistant turn.